While tidying a long Claude Desktop configuration for a law office, Rafael trimmed fields that looked redundant. Afterwards one setting behaved as though it had never been written, and another became stricter than he intended.

Claude Desktop on third-party (3P) deployments marks some fields inside objects and list entries as "required". The object or list entry that holds such a field is not valid without it. What follows depends on the key: Claude Desktop drops that entry alone, treats the key as unset, or applies a restrictive value in its place. The same kind of mistake can therefore show up as different symptoms.

Rafael compares each object against its child attributes. In `bootstrapOidc`, `clientId` is required. In `orgPluginSettings`, each entry needs `serverName`, and each item under `tools` needs both `toolName` and `permission`. He restores every required field that he had removed.